Discovering new places and connecting with the outdoors are the two things that a hiking plugin's page in the Claude marketplace says its platform helps people do. The page gives the span of those outings as "From local walks to bucket-list adventures." The claim comes from the listing for AllTrails, the outdoor exploration platform whose plugin lets people look for their next hike directly in Claude.